**Does my app container need the SPIRE Agent socket too, or just the sidecar?**

In the Kubernetes sidecar pattern for Workload Identity Federation with the Claude API, the host's SPIRE Agent socket is mounted into the spiffe-helper sidecar. The helper fetches the JWT-SVID (the workload's signed token) and writes it to a file. Your application reads it through a shared `emptyDir` volume, mounted at `/var/run/secrets/anthropic.com` in both containers. Give that volume `medium: Memory`, so the SVID, which is a bearer credential, never reaches the node's disk. Finally, set this on the application container:

```text
ANTHROPIC_IDENTITY_TOKEN_FILE=/var/run/secrets/anthropic.com/token
```